**Q: Building on the SDK with `replayUserMessages` turned on. When did queued commands start showing up in the replayed events, and as what type?**

That was an SDK addition in Claude Code 2.1.19, released January 23, 2026. It added replay of `queued_command` attachment messages, and they were delivered as `SDKUserMessageReplay` events.

The behavior was conditional: the replay of those messages applied when `replayUserMessages` was enabled. Three identifiers are involved:

- `queued_command` is the kind of attachment message that gets replayed.
- `SDKUserMessageReplay` is the event in which it arrives.
- `replayUserMessages` is the option that has to be enabled for the replay to happen.

If you expect these events and see none, check that option and confirm you are on 2.1.19 or later.